Second position among eval input sources in `/claude-api build-eval` belongs to bug reports, support tickets and "this went wrong" examples. The workflow moves to them when production logs for the Claude app are unavailable or the owner is not comfortable using them, and it asks whether a channel or tracker collects such reports. Their worth comes from the complaint itself: inputs that someone objected to are often the most valuable ones in the set.